**Drafting a permissions matrix for our Claude parent organization under Centralized Management. What can admins do with keys, and what is reserved for owners?**

The key's scopes decide it. These keys live on the API keys page of admin.claude.com, under **Identity and access**.

| Key | Parent organization role |
| --- | --- |
| Cross-organization key with group scopes only (create and delete) | Owner or admin |
| Parent-level `read:analytics` key (create) | Owner or admin |
| Cross-organization key with Compliance API scopes (create and delete) | Owner |

A cross-organization key is one that works across all organizations under the parent. The owner-only row is the one to flag: a parent organization admin can't handle a key that has Compliance API scopes.